In a quiet room, a person can talk with Claude without holding any button while speaking. Claude keeps listening the whole time and takes a natural pause at the end of a thought as the moment to reply. This behavior is hands-free mode, which is what Claude's beta voice mode uses by default. Push-to-talk mode is the second option, and the surroundings determine which of the two fits better.